**Identifying a deployment run fired by cron**

Some Managed Agents deployment runs begin because the deployment's cron schedule fired them, and not because a session was created directly against the deployment. The Claude API beta labels the cause of each kind of run through a type named `BetaManagedAgentsTriggerType`, which has two possible strings:

```
BetaManagedAgentsTriggerType = "schedule" or "manual"
```

For a run that the cron schedule set off, the matching trigger type is `"schedule"`.